A four-person window cleaning crew logs its hours on a whiteboard in the van bay. Their boss has no time-tracking system and doubts that Claude can do anything with a phone photo.

Spreadsheet upload is the fallback path in the payroll-prep skill of Anthropic's Small Business plugin, and a common one, since small crews run on paper, a shared sheet or a photo of a whiteboard. The skill tells Claude to accept any reasonable layout and map it to these columns, however they are named:

- employee name or ID
- date
- time in and time out
- break minutes, or a flag that breaks are already deducted
- hours, if the sheet is already totaled
- job, class or cost code, if tracked
- pay type: regular, PTO (paid time off), holiday or unpaid

Claude maps the whiteboard's layout onto those columns.